Human approval is the step that stands in front of sending communications or moving money in one billing plugin for Claude. Actions of those two kinds turn into approval requests in BillingMart, while writes produce drafts. The plugin whose Claude marketplace listing describes this arrangement is BillingMart's MCP server.